**File and note tools in the Zoom connector for Claude: what are they called?**

The Zoom for Claude connector has five tools for files and notes. Two carry no prefix: `create_new_file_with_markdown` and `get_file_content`. Another two begin with `hub_`: `hub_create_file_from_content` and `hub_get_file_content`. The fifth, `my_notes_get_note_content`, is the one named for notes. By name, two of the five create files and three get content. On the Claude marketplace page these tools appear by name only, without argument lists or an explanation of how the `hub_` versions differ from the unprefixed ones.